**How long unwritten data survives an Amazon S3 failure**

A recipe-planning app runs one workspace on Claude Platform and another on Claude Platform on AWS, each writing to an Amazon S3 bucket that the company owns. The on-call developer wants a single repair deadline for both and has penciled in three days.

Under Enterprise Frontier Safeguards (EFS, in beta), the deadline depends on the platform. Anthropic deletes Sealed Safety Data (encrypted prompts, responses and model reasoning) that hasn't reached the S3 bucket. On Claude Platform, the deletion comes about 72 hours after the request. On any other platform, it can come as early as about a day after the request.

Three days is thus too loose for the Claude Platform on AWS workspace, which needs a target under a day. Both clocks start at the request, so time that passes before anyone notices the failure counts.